A genealogy site now has two agents called "Records helper". The first was built in the Claude Console. The second appeared after a developer retyped its settings into `agents/records-helper.md` and ran `ant apply`, hoping to bring the original under code review.

The matching name doesn't link them. `ant apply`, the `ant` CLI command (version 1.30.0 or later) that manages Claude API resources from files, manages only what its lockfile, `claude-lock.json`, records. It can't adopt a resource created in the Console or with `ant beta:agents create`, so a file describing an existing agent creates a second one.

For an agent built in the Console, the route is **Export as code**. That download includes its own `claude-lock.json`, so applying it updates the resources built in the Console. The developer commits the downloaded files along with that lockfile, and later runs keep updating the original agent.